A cabinet maker who left a larger shop last month is writing her first proposal under her own name and has no past documents to copy a deposit or payment schedule from.

The proposal-builder skill in Anthropic's small-business plugin tells Claude to pull an owner's standard terms from past proposals rather than inventing them. Only if none exist should it use conservative defaults, and it must flag them for confirmation. The pricing method's defaults are a deposit of 30% to 50% for material-heavy work and less for pure labor; payment net 15 or net 30 (due in 15 or 30 days), matched to what the owner's invoices already say; validity of 30 days, or shorter when material prices are moving; and written approval of change orders before work proceeds.

Her cabinets are material-heavy, so the 30% to 50% deposit range applies, pending her confirmation.